**Signed in with a work account but blocked**

A developer can be on a paid Claude plan or have Console (API) access, both of which include Claude Code, and still be refused right after logging in. SSO is handled automatically for work accounts, so the usual explanation is that the workspace admin has not yet turned Claude Code on. Interference from a corporate proxy can produce the same result. The error that Claude Code shows in these cases is 403 Forbidden.